Anthropic's 20-issue triage test on Claude Fable 5.1 compared three prompt cache settings by mean cost per session in USD. Keep-alive means the 5-minute cache refreshed by a `max_tokens: 0` request every 4 minutes.

| Schedule | 5-minute | 1-hour | Keep-alive |
| --- | --- | --- | --- |
| No pauses | $2.42 | $3.09 | $2.29 |
| 10% of turns paused | $4.50 | $2.96 | $2.36 |
| Every turn paused 6 minutes | $22.89 | $3.01 | $2.62 |

Keep-alive had the lowest cost in each of the three rows.